**Half our agents were made through the SDK and half in the Amazon Bedrock console, with nobody touching permissions. Should both groups end up with the same approval behavior?**

Not necessarily. In Claude Managed Agents on Amazon Bedrock (beta), the API defaults for an unset permission policy are `auto` for agent and MCP toolsets (`always_ask` where `auto` isn't available) and `always_allow` for the memory toolset. The console sets its own values, so console-made agents may differ.

Read those agents back and check each toolset's `default_config.permission_policy` (`defaultConfig.permissionPolicy` in Java and PHP, `DefaultConfig.PermissionPolicy` in C# and Go). The same field appears in the response when you create or update an agent, so SDK code can check it at that moment.